The Influencer Content Reviewer is a workflow that Nicole Judson, Miro's Influencer Marketing Manager, built with Claude Cowork. It gave influencer scripts and captions a first pass against the event brief: what to cover, how to reference products, naming conventions and what was off-limits before the announcement. Judson told Anthropic that it cut review time in half and was reliably clean on brand consistency and brief adherence. She still handled creative judgment herself: whether content sounded authentic to the creator's voice, whether the story landed and whether the framing was on-brand without being stiff.